**Pairing session: one history manager for two kinds of Claude model**

Two engineers are designing the component that shortens long Claude API conversations. Their service routes some traffic to a model that runs the preserved-thinking check and some to a model that does not.

**Junior:** Can one client-side trim function serve both routes?

**Senior:** No. The check compares the conversation as sent. When our code trims old turns, that counts as an edit. When the server does it through context editing or compaction, it does not, so the server-side edits are the safe path on that route.

**Junior:** And the other route?

**Senior:** There we can prune on the client, collapsing bulky tool results to one-line extracts when a work phase finishes. Between prunes the message array has to stay byte-identical. Then each prune is one cold cache miss. If we touch old messages each turn, we miss the prompt cache each turn.

**Junior:** For the server route I planned compaction, the summarize-and-continue edit, firing at a token threshold.

**Senior:** Look up whether our platform offers on-demand compaction first. Where it exists, Anthropic's docs prefer it to the token-threshold form. The Compaction documentation page has the status and platforms.

**Junior:** I also drafted an `instructions` string that asks the summary to list the files changed so far.

**Senior:** Is that all it says? A custom `instructions` string replaces the default summarization prompt and is not added to it. Your draft would be the whole prompt. Rewrite it to keep the task-critical state that the default would have kept, and include the file list as one item among those.